One hundred days with zero human intervention is how long Claude is said to have kept a tomato plant alive. The claim comes from the description of a Code with Claude session devoted to the project, which reports that no person stepped in during that period. The session's title is "Claude and Sol the Trophy Tomato."